**Retrieving a skill with an `api-key` header**

A request that passes its key in an `api-key` header and targets a host ending in `.services.ai.azure.com` is addressed to a Foundry resource. To fetch a skill there, the path starts with `/anthropic` and continues with `/v1/skills/` and the skill ID.

```bash
curl https://$ANTHROPIC_FOUNDRY_RESOURCE.services.ai.azure.com/anthropic/v1/skills/$SKILL_ID \
    -H 'anthropic-version: 2026-10-21' \
    -H "api-key: $ANTHROPIC_FOUNDRY_API_KEY"
```

This curl command is the Microsoft Foundry version of Get Skill, a beta endpoint of the Claude API.